**Q: What is compaction on the Claude API, in plain terms, and who benefits from it financially?**

Compaction is a server-side edit that summarizes the conversation so far and then continues from that summary. It pays off only in sessions long enough to need it. The runs measured for the Claude Platform docs show both ends: the long run's bill dropped by roughly a third, and the short run saved nothing.

An agent that runs a deep loop and accumulates bulky tool results is a good candidate, and one that wraps up in a few turns is not. Treat the one-third figure as directional, not guaranteed, and measure your own workload. The summarization call is itself billed like any other request.